A wedding-planning assistant appends each new summary to the end of its chat log, and requests have started failing with 400 errors. A test on a brand-new, empty chat fails too.

On-demand compaction on the Claude API (beta header `compact-2026-09-04`) returns a `compaction` block that replaces the messages it summarizes. Three errors concern the shape of `messages`:

- `compaction_block_misplaced` means summarized messages still sit ahead of the block. The developer removes them so the block is first.
- A request with more than one `compaction` block gets a 400. She sends only the newest, which covers the old summary and everything after it.
- `compaction_nothing_to_summarize` means `messages` holds no `user` or `assistant` content, as with an empty list. At least one such message is required.

Replacing instead of appending fixes the first two. In Python, with `summary` as a response whose `stop_reason` is `"compaction"`:

```python
history = [{"role": "assistant", "content": summary.content}]
```